For foreign exchange work, a Claude marketplace listing offers a spot price tool (`fx_spot_price`), a forward price tool (`fx_forward_price`), a forward curve tool (`fx_forward_curve`) and a volatility surface tool (`fx_vol_surface`). The shared `fx_` prefix marks each one as foreign exchange. These four are part of the tool list published for London Stock Exchange Group's LSEG Connector.